**Working without `mid-conversation-system-clear-at-2026-08-21`**

The beta header `mid-conversation-system-clear-at-2026-08-21` enables Claude API system messages that clear at the next user message. Without it, a reminder is sent as a plain system message, on a model that accepts them, and left in place:

```json
{
  "role": "system",
  "content": "Run the linter before you report that a task is done."
}
```

A plain system message never clears, so reminders sent this way pile up over the conversation.